**Troubleshooting: no Access Transparency events in the Compliance API Activity Feed**

*Symptom:* You expected `anthropic_access` events, which Access Transparency on Claude Platform writes when Anthropic personnel view covered content, and your export shows none.

**Is the feature enabled?** Ask your Anthropic account representative, who is also the contact for requesting it. If your product is a platform serving Claude to its own end users, the feature is not offered on request; attaching a customer-managed key can turn it on, and the representative can discuss your use case.

**Has enough time passed?** An event can take up to 2 business days after the access to arrive. A scheduled export or SIEM alert built for real-time delivery can miss it. Set the lookback window to match the 2 business days.

**Were you expecting an event for a classifier run?** None is written. Anthropic's automated safety systems and classifiers process content in normal operation without generating `anthropic_access` events. Only a later view by a human reviewer produces one.

**Are you comparing against your key log?** For organizations with customer-managed encryption keys (CMEK), the cloud KMS audit log (CloudTrail, Cloud Audit Logs, or Azure Monitor) shows Anthropic using the key. Short-lived key caching means a single human read may produce no distinct decryption entry, so that log does not map one-to-one to reads.

**If everything checks out,** an empty feed means that no human at Anthropic has viewed your covered content. It does not mean automated systems never processed that content.